A glaciologist's whole team is leaving for a four-month field season with little internet access. Before departing, she wonders whether their free AI seats will still be free when they come home.

They might not be. On the Claude Team plan for scientists, Anthropic's discounted plan for verified research groups, a group that has no activity for 90 days may be returned to standard Team pricing. Anthropic's reason is that the promotional seats should go to active researchers. Four months of silence would pass the 90-day mark.

The wording is "may," so the change is something Anthropic can do and is not stated as automatic. Anthropic also says it will email the group's admin before it happens. The glaciologist should make sure that whoever is admin can read email during the season.